# Side questions in Claude Code: what `/btw` can see

A side question is a question about your current work that stays out of the conversation history. In Claude Code you ask one with the `/btw` command:

```
/btw what was the name of that config file again?
```

In the terminal, the answer appears in an overlay that you can dismiss.

## The material Claude draws on

Claude answers from the session as it stands: the messages you sent, the replies it gave, and the tool results it gathered along the way. Code that Claude has already read is fair game, and so are decisions it made earlier. A side question has no tool access, however, so the answer comes only from what is already in context. A file that nobody has opened in the session is outside its reach.

One more kind of material is visible in the terminal overlay of a local session. There, Claude also sees your newest 20 `/btw` exchanges, and it keeps seeing them until you clear them or exit Claude Code. A second side question can therefore refer to the answer of the first, although neither one entered the main history.

## Timing

You don't have to wait for Claude to finish a response. A `/btw` typed while Claude is processing runs independently, and the main turn carries on without interruption. The side question sees the whole conversation up to that moment with a single exception: the reply that Claude is still writing. If your question concerns that unfinished reply, ask it after the reply is complete.